"Learn to work agentically" is a part of AI Fluency for Scientists (beta) on Claude Academy. It contrasts two ways of using AI. In a chat you direct every step, so the AI saves you time only while you are there. Working agentically means handing over a whole workflow and knowing whether you can trust the result. Learners finish with a tested skill that does part of their work the way they would, and an agent that reports on their field every week.